**Q: I cloned anthropics/cwc-workshops and there's a CLAUDE.md inside the ship-your-first-managed-agent folder. What is it for, and how much coding will I be doing?**

That file, `ship-your-first-managed-agent/CLAUDE.md`, is the project file that Claude Code reads in the "Ship Your First Managed Agent" workshop. The workshop teaches Claude Managed Agents, and the file tells Claude Code that the person it is working with is there to learn that platform.

You won't be writing code. The file assigns all of the writing to Claude Code: "You write everything; they paste one prompt per part and then talk to the agent you built." Your role is to send one prompt for each of the four parts and then try out the agent that results. Claude Code is told to work one part at a time.